**Mode collapse and the per-case judge**

Mode collapse means that all of a Claude app's outputs converge on one style. A pairwise judge, which compares the app's output with a baseline's for one case at a time, is structurally unable to detect it: every output can be rated "better than baseline" on its own while the collection grows uniform. Where that risk applies to the app, the eval should pair the judge with a diversity metric, either programmatic or computed at the level of the whole set.